**RFC 9207 in MCP authorization**

RFC 9207 defines Authorization Server Issuer Identification, and it is one of the specifications underlying Model Context Protocol (MCP) authorization. In the OAuth 2.1 flow for HTTP-based MCP servers, the MCP client records the issuer before opening the authorization URL. After the user logs in and consents, the authorization server redirects with an authorization code and an `iss` value. The client validates `iss` before it exchanges the code for an access token.